**`skills/get` in the MCP Skills Extension**

`skills/get` is the retrieval method in SEP-2640, the Model Context Protocol (MCP) Skills Extension proposal created on 2026-04-23 (Final, kept as a historical record). Given a skill's URI, it returns that skill's entry, which consists of its metadata and its file digests. A skill is a directory of workflow instructions with a `SKILL.md` at its root. The method does not depend on how the host application arrived at the URI, and it answers for skills that no listing mentions, so it covers cases that enumeration through `skills/list` misses.